Six hours after publishing a match analysis, a chess streamer named Ilse is staring at the view count. It looks small next to her older videos, but those have been online for months. Should she worry yet?

The vidIQ plugin for Claude has a component for this moment, `vidiq-new-upload-review`. The plugin's listing says it assesses a new YouTube upload against its channel's performance at the same publication age. Her six-hour-old video is thus measured against how the channel performs at that same age, which avoids the mismatch with long-published videos.

The review applies during an upload's first hours or days, and it recommends one of three courses: wait, inspect packaging, or reassess. Ilse can run it on the new upload and see which of the three it advises.